The `returns` skill in Anthropic's anthropics/single-agent-loop-kit repository has an instruction for returns that depend on something else. Its example of such a request is "send it back if my other order is late". In that situation the agent in the support desk example, which serves the made-up company Tamberwick Home, is told to settle the other question first with the right tool and then act on the answer.